# One cloud, two offerings: reading EFS model coverage

A cloud provider's name does not determine which Claude models a company can offer under Enterprise Frontier Safeguards (EFS). EFS for customer traffic, a beta feature on the Messages API, lets a company's eligible customers use supported models while the company or the customer holds the bucket of safety data. Coverage is defined per offering, and Google Cloud and AWS each host two.

The Claude API is a useful baseline. Its beta names sixteen models. Seven are Opus models: Claude Opus 4.5, 4.6, 4.7, 4.8, 5, 5.5 and 5.6. Four are Sonnet models: Claude Sonnet 4.6, 5, 5.5 and 5.6. The rest are Claude Fable 5, 5.1 and 5.2, and Claude Haiku 4.5 and 5.5.

Claude Models on Google Cloud (Anthropic managed) supports those sixteen models exactly, also in beta on the Messages API. Its sibling, Claude Models on Google Cloud (Google managed), is narrower. It drops the Opus, Sonnet and Haiku families and keeps Claude Fable 5, 5.1 and 5.2.

AWS shows a similar split. The entry for Claude Platform on AWS is all models, whereas Amazon Bedrock (bedrock-runtime) is limited to the three Fable versions, 5, 5.1 and 5.2.

Consider a product built on Claude Opus 5.5. That model is named for EFS customer traffic on the Claude API and on the Anthropic managed Google Cloud offering, and Claude Platform on AWS lists all models. Claude Opus 5.5 is absent from Amazon Bedrock (bedrock-runtime) and from the Google managed offering, so using EFS on either of those would mean moving to a Fable model.